YouTube Transcriber is a plugin in the Claude marketplace, listed at claude.com/marketplace/plugins/youtube-transcriber. It transcribes YouTube content, handling both single videos and playlists. The method it uses is browser-based caption extraction, meaning it pulls the captions out through the browser. According to the marketplace listing, the plugin is free and needs no API key. An "Add to Claude" button appears on its listing page.